**Shipping organization instructions inside Claude Code's managed settings file**

An administrator who already distributes `managed-settings.json` for Claude Code can deliver organization-wide instructions without a second file. The text that would otherwise go into a managed CLAUDE.md is written directly into the settings under the `claudeMd` key:

```json
{
  "claudeMd": "Always run `make lint` before committing.\nNever push directly to main."
}
```

This route is open only at the managed and policy level. A developer who copies the same key into user settings, project settings, or local settings will see nothing change, because Claude Code does not honor it there.